**Q: We're on Claude Enterprise. My understanding is that our Primary Owner has to switch something on before a security tool can see any Claude conversations. Is that right?**

Yes. Anthropic's Claude changelog gives two conditions for Claude Enterprise. First, your organization's Primary Owner turns on the Claude Compliance API, the interface that lets Claude data go to security and compliance tools. Second, you connect the tool. Once both steps are done, Claude can make two kinds of data available to that tool: conversation content and activity events. If your team wants to send Claude data to a data loss prevention (DLP) or eDiscovery tool, for example, the Primary Owner enables the API and you then connect that tool.